The Service Account Workspace Member endpoints of the Claude API share one authentication requirement. List, Create, Get, Update and Delete, all part of the beta organization API, each need an OAuth access token that carries the `org:admin` scope. Admin API keys are not accepted by any of the five. The rule covers the two endpoints that use GET as well as the POST and DELETE endpoints under `/v1/organizations/workspaces/{workspace_id}/service_accounts`.